**Q: I'm new to sales tooling and a colleague mentioned "Claygent." Is that Clay's AI research agent, and what else does the platform do?**

Yes, Claygent is the AI research agent inside Clay, the sales outreach platform for RevOps and growth teams, and it helps build and enrich lead lists. Anthropic's case study on Clay describes two further features. A data organization feature takes broad segments from a CRM (customer relationship management system) and turns them into specific, targeted lists. The platform also generates personalized messaging, producing tailored content for cold calls and email campaigns, which the case study says leads to increased revenue at lower costs.